**Changing someone's role and kicking them out both go to the same `/users/{user_id}` path, right? Just different HTTP methods?**

Correct. In the Claude API's beta Organization endpoints, both operations address the member by user ID at one path, and the method decides what happens:

```
POST   /v1/organizations/users/{user_id}
DELETE /v1/organizations/users/{user_id}
```

The `POST` form is Update User, which changes the member's organization role. The `DELETE` form is Remove User, which takes the member out of the organization. Someone who should stay with a different role needs the `POST`, and someone who should no longer be a member needs the `DELETE`.